With two minutes before his shift begins, an auto repair shop owner wants to know where on the page to look. The HTML pulse page from the business-pulse skill in Anthropic's small-business plugin has a fixed arrangement. The #1 Priority, the single most important thing to act on today, gets its own panel at the top. Cash balance, month-to-date (MTD) revenue and weighted pipeline appear as stat tiles with their deltas as context lines. Each section's 🟢/🟡/🔴 status becomes a status pill labeled good, warn or critical. Watch-list risks are laid out as a table with tabular-nums amount columns. Any connectors that were unavailable are listed in one quiet appendix line.